**Why QuickBooks summary totals are not quoted directly in cash-flow-snapshot**

The cash-flow-snapshot skill belongs to Anthropic's Small Business plugin, published in the GitHub repository anthropics/knowledge-work-plugins. It builds a 30/60/90-day cash flow forecast, and QuickBooks is one of the ledgers it can read for accounts receivable (AR), accounts payable (AP), fixed costs and the cash balance. Its instructions carry a blunt warning in bold: "QuickBooks summary fields lie." A summary field is a total carried in a report's summary object, as opposed to the report's individual rows.

Two failures are named. The first concerns the AP aging summary, the report that sorts payables into buckets by age. According to the skill, that summary nets vendor credits into its buckets, so the overdue figure can come out negative. The second concerns the profit and loss (P&L) summary, which the skill says can report expenses as zero even though real expense rows exist.

Before Claude quotes any total from a QuickBooks summary object, the skill has it read `shared/quickbooks-report-traps.md`, written from the skill's folder as `../../shared/quickbooks-report-traps.md`. The remedy is stated in one sentence: "Total the rows, or use the detail call."

That shared file is separate from the two reference files that the skill loads under specific conditions. `reference/gotchas.md` is loaded when a connector returns unexpected data or when variance is extreme. `reference/examples/worked-example.md` is loaded when Claude is modeling the output format for a new data shape. The triggers differ in timing: the traps file comes before any QuickBooks summary total is quoted, whether or not the number looks odd, while the gotchas file responds to data that has already come back unexpected or extremely variable.